The variant manifest is a handoff contract in the claude-for-manufacturing plugin, which lives in the GitHub repository anthropics/claude-plugins-official. The `design-space-explore` skill emits it and the `trade-study-report` skill consumes it. Its content is the set of design variants together with their measured properties. Criteria, weights and scores are left out of it on purpose: those three belong to the trade study matrix, which `trade-study-report` loads separately from the manifest.